**Questions and answers for teams planning approval gates with Claude Code hooks**

*What do we need before writing anything?*
A written list of the approvals your change process requires. Engineering leadership draws it up with change management and compliance, naming the human gates that must survive, such as change management sign-off, release authorization and edits to protected paths.

*Who builds the gates?*
The platform engineer expresses each listed gate as a hook, a script that runs before Claude acts and allows, asks or blocks. Writing the hook also settles the definition of approval. It might be an approved change ticket, or it might be the release manager's sign-off.

*Is this only for releases?*
No. Releases are the most obvious use, but a hook can sit in front of any action Claude takes. One can block changes to migrations and infrastructure during build unless a change ticket exists. Another can prevent the agent from modifying test files in the middle of a fix task.

*Can a release hook be the only check on production?*
It shouldn't be if it recognizes environments by MCP server name. The person who adds a server chooses its name. When managed settings admit any server whose URL matches `https://deploy.example.com/*`, a server called `deploy-dev` could actually point at production. Make the production deployment server check the change ticket too.

*Will we be able to see what the gates decided?*
Claude Code can log timestamped allow and block decisions once OpenTelemetry events are being exported. One gap exists on older builds, which record nothing when a managed hook refuses a direct tool call.